**The chart's egress policy after a forward proxy is added**

The egress policy in the Helm chart for a Claude Enterprise MCP tunnel has an Anthropic rule and an `mcpServers` list. When a running stack's HTTP forward proxy was added under `networkPolicy.egress.mcpServers`, the policy is unfinished: the pods keep their direct route to Anthropic until a second change removes it. That change must wait until the tunnel client's `doctor` command, which reports how the client connects to Anthropic, shows the forward proxy in use on every pod.